# Three decisions when building a computer use agent

These questions concern the computer use toolset, `computer_toolset_20260801`, on the Claude Messages API with `claude-opus-5-6`. The toolset lets the model request desktop actions that your application executes.

## Which tools belong in the request?

Computer use is typically paired with the text editor tool and the bash tool. In the Python SDK, one call declares the three, and no beta header is involved:

```python
client = anthropic.Anthropic()

response = client.messages.create(
    model="claude-opus-5-6",
    max_tokens=1024,
    tools=[
        {"type": "computer_toolset_20260801"},
        {"type": "text_editor_20250728", "name": "str_replace_based_edit_tool"},
        {"type": "bash_20250124", "name": "bash"},
    ],
    messages=[{"role": "user", "content": "Save a picture of a cat to my desktop."}],
)
```

## What does each action get back when one fails?

A response can contain a batch action, which is several `tool_use` blocks to be run in order. Suppose the batch is `left_click`, `type`, `screenshot`, and the typing fails. The `tool_result` depends on each block's position:

| Block | Outcome | Result to send |
|---|---|---|
| `left_click` | Succeeded | Its normal result, such as the text `OK` |
| `type` | Failed | `is_error: true` and text describing what went wrong |
| `screenshot` | Never run | `is_error: true` and the halt text |

The halt text is exactly `Not executed: an earlier computer action in this turn failed.` With the three outcomes distinguished, `claude-opus-5-6` revises its plan on the following turn.

## When should a person be asked to approve?

If your application requires a human's confirmation for consequential actions, check before every block, not once the turn is over. One batch may hold all the steps of a multistep action, so the whole thing can be completed inside a single turn.